The `citations` array in a Claude web search response comes with a display requirement. When the output of the Messages API is shown directly to end users, citations to the original source must be included. The rule differs for modified output, which covers reprocessing Claude's text or combining it with your own material before display. In that case, show citations as appropriate, based on consultation with your legal team.